A visitor who types anthropic.com/learn into a browser, or follows a link to it, is now redirected to a different site. The redirect leads to Claude Academy, which is generally available at academy.claude.com and holds courses, tutorials and completion badges for learning Claude and AI in one place on the web.